An existing Anthropic commitment can cover Claude usage in a linked product, and paying as you go is the other option. Not every credit qualifies, since some can't be used, and the arrangement does not absorb the product's own subscription, which is billed separately if one is charged. These are the terms of linked billing, a beta feature for Claude Platform organizations that Anthropic bills directly, as supported by Railway.